`start_char_index` and `end_char_index` are the location fields of a `char_location` citation, the format that the Claude API uses for plain text documents. The start counts from 0, and the end is exclusive, so the character at the end index is outside the passage.

```json
{
  "type": "char_location",
  "cited_text": "The exact text being cited",
  "document_index": 0,
  "document_title": "Document Title",
  "start_char_index": 0,
  "end_char_index": 50
}
```

These values cover characters 0 through 49. The `cited_text` value isn't counted toward output tokens.